Two background jobs at a logistics firm sometimes edit the same stored note about delivery routes. Oleg wants his job's write to go through only when the note is in the state he expects, and he had been considering a lock table of his own.

The beta Update a Memory endpoint on Amazon Bedrock (`POST /anthropic/v1/memory_stores/{memory_store_id}/memories/{memory_id}`) has a body parameter for conditional writes. `precondition`, an optional `BetaManagedAgentsPrecondition`, states the condition that the memory (a text document in a memory store) must meet for the update to apply. If the condition fails, the request fails with HTTP status 409. Oleg's job can check for 409 and decide what to do next, for example retrieving the memory by its ID again. If he omits `precondition`, nothing is checked and the memory is updated unconditionally.